**Troubleshooting: failed writes to the RBAC group default Claude Code managed settings**

This entry covers `POST /v1/organizations/claude_code/managed_settings/rbac_group_default`, part of the beta Claude Code Managed Settings API for Claude Enterprise organizations.

*The call returns `404`.* Two documented conditions produce this status. Either the request lacks the header `anthropic-beta: ce-claude-code-managed-settings-2026-10-06`, or the organization is not enabled for this beta. Check the header first, since it must be present on every request.

*The call returns `503`.* The write may have gone through even though the status reports a failure. Sending the same request again is safe.

*The call returns `400`.* Look in the response body at `error.details.error_code`, which is where the endpoint reports its specific error codes. With status 400 the possible values are:

- `cmek_feature_unsupported`
- `cmek_key_disabled`
- `request_body_timeout`
- `settings_document_limit_exceeded`
- `settings_history_limit_exceeded`

*The call returns `403`.* The endpoint-specific code for this status is `sandbox_egress_restricted`, found in the same `error.details.error_code` field.

*The status or body matches none of these.* The endpoint can also return the general HTTP errors that any Claude API method may return, so a client should not assume the list above covers every failure.